A developer building a price-comparison assistant sees Claude ask for three browser steps at once: click the search box, type a product name, press Enter. Her code fires all three concurrently, and the text sometimes gets typed before the box has focus.

With the browser use tool on the Claude API (`browser_toolset_20260801`), each browser action is a member tool, and a turn holding several member `tool_use` blocks is a batch action. Its response shape matches parallel tool use, which explains the mistake. The difference is that the application runs the blocks in the order they appear, because later calls usually depend on earlier ones.

Her fix is a sequential loop: `left_click`, then `type`, then `key`. She then sends a single `user` message with one `tool_result` for every `tool_use`, matched by `tool_use_id`, each carrying `"toolset_name": "browser"`. A short acknowledgment such as `Clicked element ref_3.` serves as result text.